Two modes of working with Zoom recordings divide the skills in the Recording & Transcription use case of the partner-built Zoom plugin for Claude. Pipeline mode takes two skills: receiving `recording.completed` events is the job of `zoom-webhooks`, and downloading recordings and transcripts falls to `zoom-rest-api`. Agent mode takes one: when an AI drives the retrieval of transcripts and summaries, the skill listed is `zoom-mcp`.